Picture a support chatbot on the Claude Messages API whose traffic rises and falls through the day. Its organization holds an existing Priority Tier commitment, meaning tokens per minute that receive prioritized handling. The team wants each call to take that capacity while some is available and to continue on the organization's other capacity once it isn't. That is the behavior of the `"auto"` value of the `service_tier` parameter, which is also the default. An organization without a commitment gains no Priority Tier access from this value, since the tier is limited to existing commitment holders. Service tiers are a legacy feature.